**Q: I'm a product manager, not a designer. What could I realistically make with Claude Design, and can engineers use the results?**

Once Claude Design is set up for your organization, you can describe a user interface in words and receive a working interactive prototype or mockup. It also builds polished single-page sites, such as microsites and landing pages.

When something needs to change, annotate the design with inline comments placed directly on the canvas, then ask Claude to implement them. For engineering, Claude Design exports the design intent so developers can use it with Claude Code or with the development workflow they already have. Your output reflects the brand when a design system is in place; without one, it is functional but generic.